**My Claude-powered app feels slow. Where do I start reading?**

*I looked through the model pages for speed tips and came up short. I also don't really know how to put a number on "slow".*

The Reduce Latency page handles both needs. It lists ways to reduce Claude API latency, and it explains how to measure latency:

```
https://platform.claude.com/docs/en/test-and-evaluate/strengthen-guardrails/reduce-latency.md
```

It is easy to miss, since it lives under `test-and-evaluate/strengthen-guardrails` and not among the model pages. If you also want to see how Claude models compare on speed, comparative latency for all models is on the Models Overview page at `https://platform.claude.com/docs/en/about-claude/models/overview.md`.